**I like to read a config before I load it. What MCP settings does the Slack plugin from knowledge-work-plugins use in Claude Code?**

The settings are in the plugin's `.mcp.json` file:

```json
{
  "mcpServers": {
    "slack": {
      "type": "http",
      "url": "https://mcp.slack.com/mcp",
      "oauth": {
        "clientId": "1601185624273.8899143856786",
        "callbackPort": 3118
      }
    }
  }
}
```

One server, named `slack`, sits under `mcpServers`. Its type is `http` and its URL is `https://mcp.slack.com/mcp`, which is Slack's hosted MCP server. The `oauth` block carries two values: the client ID `1601185624273.8899143856786` and the callback port `3118`. Claude Code applies this configuration automatically when the plugin loads.